**Q: Is there anything in the Claude marketplace that helps me find where my tokens are going across my setup?**

Yes. Token Efficiency Audit is a plugin listed in the Claude marketplace, and its stated purpose is to audit and optimize token usage. Tokens are the units of text that a model reads and writes. The listing names four areas that the plugin covers: skills, scheduled tasks, plugins and MCP connectors, meaning the connectors that link Claude to outside tools over MCP. The job is described in two parts, auditing the usage and optimizing it. The plugin's marketplace page at claude.com/marketplace/plugins/token-efficiency-audit has an "Add to Claude" button.